Mailbox search approval in Claude for Outlook is the prompt that appears before Claude uses the add-in's own access for either of two things: searching email by keyword or date, or listing more than 25 emails from the user's folders in a single step. A step means one piece of code that Claude runs, and one request may take several steps, so the threshold of 25 is counted per step and not per request. The prompt stops on a device where the "Always allow mailbox search" switch is on.